Hospital kitchen supervisor Amara has drafted a plan for how her team will keep its menu-costing spreadsheet running, and she wants a blunt check of it rather than polite suggestions.

The Claude marketplace plugin What If the Steward Built This, by Lex from SigmaStudioz, gives what its listing calls a plain-verdict review when someone asks to have the Steward take a look. The review covers five things:

- the asset, with its numbers;
- what stays protected and who may touch it;
- the team's own past rule;
- a runbook (written operating steps) that a second person has performed;
- a fallback for every single point of failure, meaning any one part whose loss would stop the work.

Amara gets this review by asking to have the Steward take a look at her plan for the spreadsheet.